A backend engineer is writing a small HTTP wrapper in his team's own codebase for submitting large groups of Claude requests. He wants typed fields for the endpoint's headers and needs to know which to model as mandatory.

For the Create a Message Batch endpoint of the Message Batches API, `POST /v1/messages/batches`, three headers are accepted as optional strings: `anthropic-version`, `anthropic-user-profile-id` and `anthropic-workspace-id`. His wrapper can therefore treat each of the three as a string field that may be left unset.

One of them has a batch-wide effect that deserves a comment in his code. `anthropic-user-profile-id` names the user profile to which all requests in the batch are attributed, and it is meant for acting on behalf of a party other than his own organization. A request whose `user_profile_id` body field conflicts with that header is errored.